Fast mode is a Claude Platform feature that delivers faster output from Claude Mythos 5.2. It applies to Messages API requests and is billed at premium pricing. Claude Mythos 5.2, whose model ID on the Claude API is `claude-mythos-5-2`, has a comparative latency rating of Moderate and is open only to organizations verified through Anthropic's verification programs.